**Getting real-time speech-to-text in the Zoom Video SDK for Linux**

For live speech-to-text, an application implements `onLiveTranscriptionMsgInfoReceived()` in its delegate to receive transcription messages. Before starting, it checks the boolean result of `canStartLiveTranscription()`; if true, it calls `startLiveTranscription()`, and later `stopLiveTranscription()`. The recording and live-stream checks return a `ZoomVideoSDKErrors` value, whereas this one returns `bool`. The Zoom plugin's singleton-hierarchy guide (partner-built, in anthropics/knowledge-work-plugins) assigns these calls to the Live Transcription Helper, `IZoomVideoSDKLiveTranscriptionHelper`, fetched with `getLiveTranscriptionHelper()`.

```cpp
IZoomVideoSDKLiveTranscriptionHelper* trans = video_sdk_obj->getLiveTranscriptionHelper();
if (trans->canStartLiveTranscription()) {
    trans->startLiveTranscription();
}
```